**Q: We serve a skill over MCP that has another skill inside its folder. If the agent reaches the inner `SKILL.md` by way of the outer skill, do the inner links resolve from the outer folder?**

They resolve from the inner folder. SEP-2640 (MCP Skills Extension, created 2026-04-23) covers nested skills explicitly: each `SKILL.md`'s references resolve against its own directory. A skill's root is the directory that contains its `SKILL.md`, so a relative reference in a nested skill's `SKILL.md` resolves against the nested skill's root.

How the file was reached has no effect. A link such as `references/GUIDE.md` in the inner `SKILL.md` points to the `references` directory under the inner skill's root, whether the client came through the outer skill or opened the inner file directly by URI.